A ticketing site for local theaters decodes the login token, grabs the user identifier, and creates a session without any checks. It also caches the token for an hour. Both habits need to change.

In signing in with Claude (a Beta Service), the ID token is a signed JWT, and an app has to validate it before using any claim. These claims state its origin, audience and lifetime:

| Claim | Value |
| --- | --- |
| `iss` | `https://identity.anthropic.com/users` |
| `aud` | The app's client ID |
| `iat`, `exp` | Issue and expiry times |

An ID token expires 10 minutes after it is issued, so the hour-long cache outlives it. The site's validator must also allow for ID tokens returned by a refresh, which carry fewer claims than those from a sign-in: they have no `nonce`, `auth_time`, `email_verified`, or `amr`.